A creator's present view of AI may have come from analysis, from experience, or from the discourse surrounding them. Identifying which of the three produced it is something learners do early in the Claude Academy course "AI Fluency for Creative Work," which wants outcomes on AI use to follow from analysis and not from a default. The prompt for this appears as the lesson reflection of the first lesson, "Welcome to AI Fluency for Creative Work."